A farm-sensor firmware project keeps its GitHub Actions steps as plain command-line scripts. Its maintainer wants a job to have Claude summarize test logs, and first needs GitHub's signed proof of the run saved on disk, without writing any JavaScript.

For Workload Identity Federation (WIF) with the Claude API, that proof is GitHub's OIDC token, a JSON Web Token (JWT) that is later exchanged for a short-lived Anthropic access token. The job needs the `id-token: write` permission. Inside it, the runner exposes `ACTIONS_ID_TOKEN_REQUEST_URL` and `ACTIONS_ID_TOKEN_REQUEST_TOKEN`. The step calls the URL, sends the request token as a bearer credential, and appends the audience as a query parameter:

```yaml
- name: Fetch GitHub OIDC token
  run: |
    curl -sS -H "Authorization: Bearer $ACTIONS_ID_TOKEN_REQUEST_TOKEN" \
      "$ACTIONS_ID_TOKEN_REQUEST_URL&audience=https://api.anthropic.com" \
      | jq -r .value > /tmp/gha-jwt
```

Here the audience is `https://api.anthropic.com`. The `jq -r .value` filter extracts the JWT from the response, and the redirect writes it to `/tmp/gha-jwt`.